**Where do I pass the `flagged_messages:read` token in my code?** New to this. I signed in with `ant`, but I don't see where the token goes.

You don't pass it yourself. On Claude Platform, when you read a Safety Case's flagged messages with the Safety Cases API (beta, part of the Compliance API), the CLI and the SDK take the token from your sign-in or from your federation settings. In Python, the client is created with no arguments:

```python
client = anthropic.Anthropic()
```

What you must do is clear anything that takes precedence over that token. Unset `ANTHROPIC_API_KEY`, `ANTHROPIC_AUTH_TOKEN`, and any other variable that overrides it:

```bash
unset ANTHROPIC_API_KEY ANTHROPIC_AUTH_TOKEN
```

The same cleanup applies to a workload that gets its token through Workload Identity Federation.